**What is the Litera plugin in the Claude marketplace?**

Litera is a listing in the Claude marketplace, found at claude.com/marketplace/plugins/litera, aimed at lawyers and law firms. It adds two kinds of capability to Claude. The first is document comparison that produces what Litera describes as a legal-grade redline, meaning a marked-up version that shows the changes between drafts. The second is search over a firm's own information: its clients, matters, relationships, finances, and experience. Both are used inside Claude. The connector is intended for current Litera customers, so a firm needs a Litera Platform account before its people can use it.